The head of customer support wants an outside language model to draft replies inside the help desk and asks counsel whether that is fine. The `is-this-a-problem` skill, from the product-legal plugin in Anthropic's GitHub repository anthropics/claude-for-legal, treats this kind of request as a possible trap.

For using an AI vendor or LLM, the skill notes that vendor AI terms may permit training on inputs and that the use case may need an AIA, an assessment the skill's examples say should be confirmed done before shipping. Claude asks: "Is there an AI addendum? What data goes into the model?"

For adding AI to a feature, the use case may be new to the registry and may trigger an AIA requirement. Claude asks: "What does the AI do — assistive or automated? Who does it act on?" Both questions are flagged and routed to:

```
/ai-governance-legal:use-case-triage
```